Reporting on flagged comments after a batch moderation request to the Claude API calls for three lookups per violation. In Python, indexing the submitted list `user_comments` by the violation's `"id"` recovers the comment, joining `"categories"` with commas gives a readable list, and `"explanation"` supplies the reason. The violations come from the object returned by Anthropic's example function `batch_moderate_messages`, stored as `response_obj`.

```python
response_obj = batch_moderate_messages(user_comments, unsafe_categories)

for violation in response_obj["violations"]:
    print(user_comments[violation["id"]])
    print(", ".join(violation["categories"]))
    print(violation["explanation"])
```